Lucía's birdwatching journal for iPhone and Mac writes trip summaries with Claude, and it uses App Attest for its calls. She wants to move to a newer model and wonders whether it is reachable that way and whether her store listing is affected.

On January 5, 2027, iOS and macOS apps that use App Attest became able to call Claude Opus 5.6 and Claude Fable models. Her app can therefore choose Claude Opus 5.6 or a Claude Fable model while continuing to use App Attest.

The switch carries one condition. Claude Opus 5.6 and Claude Fable models require 30-day data retention. An app that uses one of them should have its App Store privacy details checked, so Lucía should review what her listing says before she ships the build. The Models and data retention guide has the details.